**Anthropic Java SDK 2.28.0 and 2.29.0: authentication features**

Version 2.28.0 of the Anthropic Java SDK (2026-05-04) added Workload Identity Federation, interactive OAuth and auth profiles to the client, along with support for setting headers through the environment. Version 2.29.0 (2026-05-05) allowed the client to target a workspace for OIDC (OpenID Connect) federation token exchange.